# Three Layers of One Rule: An Edit Followed Through Claude Code

Claude Academy's example repo belongs to an insurer. Its `secure-api-review` skill, a folder of instructions for Claude, says that fields tagged `pii` in the OpenAPI schema must never appear in logs or error messages. One script, `scripts/check-endpoints.sh`, tests that rule, failing when such a field reaches a log call or a raised error.

**While writing.** The skill tells Claude the rule and names the script. This makes violations rare.

**At the edit.** Suppose Claude edits an endpoint file in `claims-api/routes/` and logs a customer's name. The hook `.claude/hooks/api-policy.sh` runs the same script and Claude sees:

```text
secure-api-review rule 4: a pii field reaches a log or an error message.
claims-api/routes/status.py:10: policy_holder_name
```

With the hook in place, violations become close to impossible. It depends on `jq`, and if `jq` is absent or fails, it tells Claude that the edit was not checked. It checks only the changed file, which is deliberate: hooks run on each matching action, and file edits and shell commands make up most of Claude's actions during implementation, so build-phase hooks should be fast and narrow. Heavier work such as the full test suite waits for the commit or the pull request.

**At the pull request.** A hook matching `Edit|Write` does not fire when a shell command rewrites the file. The same check therefore runs again as a required check and catches anything that reached the branch another way:

```yaml
name: API policy
on: pull_request
jobs:
  check-endpoints:          # a required check in branch protection
    runs-on: ubuntu-latest
    steps:
      - uses: actions/checkout@v4
      - run: scripts/check-endpoints.sh claims-api/routes/*.py
```